**Is there anything in Anthropic's Small Business plugin about Gmail going wrong? I'm building on it and want to know the known pitfalls.**

Yes. The file `small-business/shared/gmail-inbox-traps.md`, in the GitHub repository anthropics/knowledge-work-plugins, describes three Gmail traps for skills that read mail. Any of them can lead a skill to report something wrong with full confidence, or to leak something it should keep private. The first is a label search by ID, which silently comes back empty. The second is an inbox made up mostly of machine-generated mail, which inflates any count of human messages. The third is reproducing an authentication code, such as a one-time password, outside the inbox. The file gives a rule for handling each one.